Two different causes can stop a request on Claude Platform on AWS, which controls access with AWS IAM. One is a principal that lacks the IAM action for a supported route. The other is a route that the platform does not offer at all. In the second case there is no action to grant: only public Claude API routes mapped to an `aws-external-anthropic` IAM action are supported, and the gateway denies every other public route as unavailable.